For months, a scheduled export at a hotel chain fetched data from Claude Platform's Compliance API without trouble. One morning every call returns 401, and the scheduler keeps rerunning the job in the hope that the fault clears.

A 401 Unauthorized points at the key itself. The Compliance API sends it in three situations: it does not recognize the key, the key has been deactivated, or the key has expired. Repeating the request with that key unchanged is not the remedy.

The export should treat 401 as non-retryable, halt, and notify whoever manages the key. That person either re-enables the key or replaces it with another. Only after one of those steps should the job resend its request. A key that lacks a needed scope produces a different status, 403, which has a different fix.